A hardware store's assistant has looked up stock for a customer, and the developer is unsure how to lay out the follow-up request that returns the result. The app shows progress updates, the notes `claude-opus-5-5` writes between tool calls, using `thinking.display: "updates"` and the `thinking-display-updates-2026-08-18` beta on the Messages API.

The `messages` array holds three turns in order: the user's question, Claude's first response sent back whole, and a user turn with the result. "Whole" means the `tool_use` block plus any thinking blocks. In Python:

```python
tool_use_id = "toolu_01D7FLrfh4GYq7yT1ULFeyMV"

messages = [
    {"role": "user", "content": "Do you have 8 mm anchors?"},
    # First response, whole, with any thinking blocks.
    {"role": "assistant", "content": [
        {"type": "tool_use", "id": tool_use_id,
         "name": "check_stock", "input": {"item": "8 mm anchor"}},
    ]},
    {"role": "user", "content": [
        {"type": "tool_result", "tool_use_id": tool_use_id,
         "content": "14 boxes"},
    ]},
]
```

The `tool_use_id` of the `tool_result` block repeats the `id` of the call that it answers.